**What does the `inspection-to-capa` skill in Claude for Manufacturing actually cover?**

It covers the quality chain end to end. `inspection-to-capa` is Chain 2 of the Claude for Manufacturing plugin, published in the GitHub repository anthropics/claude-plugins-official, and it links two member skills in order: `ncr-writeup` → `root-cause-capa`. The skill describes its path as running from "we found a bad part" to "we fixed the reason, and we can prove it." A run begins with a finding and a nonconformance report (NCR). It ends on the 8D, the eight-discipline corrective-action report, together with a redacted pack for the customer. The plugin's README labels the project a reference implementation that is not actively maintained or monitored.